# Worked example: one deploy command, then three environments

Suppose a Claude Code plugin needs a deploy command. The plugin-features reference in Anthropic's plugin-dev plugin (command-development skill) offers two relevant patterns. Both locate files through `${CLAUDE_PLUGIN_ROOT}`, the variable that resolves to the plugin directory's absolute path.

**Version one: fixed settings.** The configuration-based pattern, recommended when settings should stay consistent across invocations, reads one file with an `@` reference and gathers live details with bash execution.

```markdown
---
description: Deploy using plugin settings
allowed-tools: Read, Bash(*)
---

Load configuration: @${CLAUDE_PLUGIN_ROOT}/deploy-config.json

Deploy to $1 environment using:
1. Configuration settings above
2. Current git branch: !`git branch --show-current`
3. Application version: !`cat package.json | grep version`

Execute deployment and monitor progress.
```

**Version two: settings chosen by argument.** When the command should behave differently per environment, the reference recommends the environment-aware pattern, which puts the first argument, `$1`, into the path.

```markdown
---
description: Deploy based on environment
argument-hint: [dev|staging|prod]
---

Environment config: @${CLAUDE_PLUGIN_ROOT}/config/$1.json

Environment check: !`echo "Deploying to: $1"`

Deploy application using $1 environment configuration.
Verify deployment and run smoke tests.
```

Passing `staging` points the reference at `config/staging.json` under the plugin root.

**When a run fails.** A "file not found" error calls for three checks from the reference: the file exists in the plugin directory, its path is correct relative to the plugin root, and its permissions allow reading or execution. A variable that never expands calls for three others: the command is loaded from a plugin, bash execution is allowed, and the syntax is exactly `${CLAUDE_PLUGIN_ROOT}`.